"If a tool shows up halfway through the conversation, does the schema enforcement get rebuilt?" The question comes from the lead developer of a shipping-label generator, which runs its tools in the Claude API's strict mode and is about to load rarely used carrier tools only on demand.

On Claude 5.5 and earlier models, grammar caching survives. Strict mode constructs a grammar from the full list of tools, whether or not a tool is marked with `defer_loading`, the setting that holds a tool out of the system-prompt prefix until tool search discovers it. Deferral and grammar construction are independent on those models.

The label generator therefore keeps both caches when a carrier tool loads dynamically. Grammar caching holds because the full list is the input, and prompt caching holds because the discovered tool arrives as a `tool_reference` block in the conversation history.